**Choosing between a feature and a server-held conversation**

A request can't always have both a given feature and the smaller payloads of a message thread (Claude Messages API beta, header `message-threads-2026-08-12`). If the feature is dispensable, remove it. If it matters more, omit the `thread` field. To learn which feature caused the conflict, read `error.details.unsupported`, keeping in mind that the API doesn't always include it. The error that signals this choice is the 400 `thread_unsupported_request`, which is raised before the model runs.